**Q: I'm the admin of one child organization under our Claude parent org. With several identity providers connected, what's still mine to control?**

Your group-to-role mappings stay with you. In Claude centralized management, child organization admins keep the mappings that turn groups into roles for their own organization, choose which identity provider each mapping applies to, and can see which identity provider each synced group came from. The identity providers themselves (the connected SSO applications) and the domains are managed by parent owners and admins, so adding a provider or rerouting a domain is a request for them. Multiple identity providers are in beta for parent organizations enrolled in centralized management, on Enterprise plans and Claude Platform.